Fast mode rate limits govern Claude API requests that carry this setting:

```json
{
  "speed": "fast"
}
```

They are separate from the standard rate limits and apply to every model with fast mode. A request that exceeds one receives a 429 error with a `retry-after` header, which gives the number of seconds to wait. Fast mode isn't available on Claude Platform on AWS.